**Q: My home directory is behind a symlink, and Claude Code's sandboxed commands can't write to the folders I allowed. Should I replace all my `~/` entries with absolute paths?**

Add to them instead of replacing them. Keep your `~/` allow and deny entries in the Bash sandboxing settings, and put each entry's real path beside it. Start by finding the real path of your home directory in your shell:

```bash
cd ~ && /bin/pwd -P
```

The command prints a path such as `/data/you`. Order matters for the edits: update the deny entries first, because the sandbox may not enforce a deny entry that lacks its real path, and update the allowed paths afterward. If an administrator manages your sandbox settings, ask them to make these changes.